**Our job sends Claude the same big prompt on Amazon Bedrock once an hour. I assumed cached prompts stick around all day, so this should benefit from caching, right?**

That schedule is too slow. Claude Academy's Claude with Amazon Bedrock course gives the lifetime of the prompt cache as only 5 minutes. Prompt caching stores the work Claude did on your content so later requests can reuse it, but with a 5-minute lifetime the work saved by one hourly run is gone before the next run begins.

The feature is most useful when identical content goes out repeatedly within a short timeframe. A user asking several quick questions about one long text fits that pattern, and so does a burst of requests that share one system prompt.